**Account plugins and Claude Code command-line plugins**

A plugin on your Claude account, meaning one added in claude.ai or the Claude desktop app, also loads in your Cowork tasks. A plugin is an installable package of skills, MCP connectors, commands, and agents. There is an exception to account storage: plugins that you install from the Claude Code command line aren't added to your account.